**Two Claude Tag channel rules match the same Slack channel, each with a different self-hosted environment. Which wins?**

Scope decides first, then the pattern. The environment of a rule on the channel's workspace is used before that of a rule for all workspaces. Among rules in the same scope, Claude uses the pattern with the most characters that aren't wildcards.

Take a channel named `inc-db-42`. If `inc-*` and `inc-db-*` are both on its workspace, `inc-db-*` sets the environment because it has more non-wildcard characters. If `inc-*` is on the workspace and `inc-db-*` is for all workspaces, `inc-*` is used. The channel's own **Environment** setting takes priority over either rule.